**Does the Zoom plugin's Flutter video skill have a quick checklist, and something for initial setup?**

It has both. The `zoom-video-sdk-flutter` skill, which covers the Zoom Video SDK for Flutter within the partner-built Zoom plugin for Claude in anthropics/knowledge-work-plugins, includes `RUNBOOK.md`. That file is described as a "5-minute preflight and debugging checklist" and is listed under Operations in the skill's documentation index. For getting a project started, the Setup Guide at `examples/setup-guide.md` covers package setup and platform prerequisites.